The identifier `claude-opus-5-6` selects Claude Opus 5.6 on the Claude API. It is a fixed model ID: nothing follows the version number, so there is no date suffix to add, and there is no separate alias for the model. During a migration of Messages API code, this string takes the place of the previous ID, such as `claude-opus-5-5` or `claude-sonnet-5`. Changing the ID alone can still lead to 400 errors, because Claude Opus 5.6 rejects some request settings.